# Anatomy of one tool-calling turn in the Claude Messages API

This walkthrough follows a request to Claude Opus 5.6 that lists a custom `get_weather` tool in its `tools` parameter and asks: "What's the weather like in San Francisco right now, and what time is it there?"

**The request.** It doesn't set `tool_choice`, the parameter that governs whether tools get called. Because tools are provided, the default is `auto` (with no tools it would be `none`). Under `auto`, Claude Opus 5.6 can call any provided tool or simply respond.

**The reply.** One possible assistant message is:

```json
{
  "role": "assistant",
  "content": [
    {
      "type": "text",
      "text": "I'll help you check the current weather and time in San Francisco."
    },
    {
      "type": "tool_use",
      "id": "toolu_01A09q90qw90lq917835lq9",
      "name": "get_weather",
      "input": { "location": "San Francisco, CA" }
    }
  ]
}
```

**The first block** is commentary. Claude Opus 5.6 often says what it's about to do, which helps the user follow along. A system prompt, or `<examples>` placed in a prompt, can steer the style and content of such text. Its wording and approach still vary, so an application handles it like any other assistant-generated text and doesn't parse it for a fixed format.

**The second block** is the call itself. It has an `id`, the `name` of the tool, and an `input` object holding the arguments, here a `location`.

**The follow-up.** The application looks up the weather, then sends the outcome to Claude as a `tool_result` block in its next request.